**Q: Config A scored 3 points above config B on one pass of our eval. Ship A?**

A 3-point gap from one pass doesn't justify that. When you search Claude model × effort cells (each cell is one model at one effort level) for a cheaper setup, a single eval pass is pass/fail evidence and cannot rank cells. Sampling alone can move a score several points: one recorded small-set example swung about 8 points, ±6 across repeats, which swallows your gap.

A single run does give dependable telemetry, namely the realized thinking tokens, output tokens and tool rounds per case. Compare A and B on those, and repeat the runs before reading anything into a small score difference.